**What's the mistake people make when moving a chat-style Claude Managed Agents client over to outcomes?**

Keeping the old kickoff message. Chat sessions start with `user.message`, so it is tempting to send one next to `user.define_outcome`, the event that sets a task and a grading rubric in the Managed Agents beta. Don't. The agent starts working as soon as it receives the outcome, and the event's `description` already serves as its task.

One exception exists. An outcome worded in general terms, such as "fixes the reported bug", doesn't contain the thing to work on, so the bug report has to arrive as a `user.message`. In that case send the message first and the outcome second, together in a single `initial_events` array.